Claude Team and Enterprise organizations were the ones given access, in beta, when Anthropic introduced live web pages built from coding sessions on June 18, 2026. The feature worked from the Claude Code CLI and from the desktop app, while any browser could display the finished pages. The feature in question is artifacts in Claude Code.